# Worked example: an EFS bucket held by one customer of a Claude-based product

A software company offers Claude to its own customers, and one customer will hold its own S3 bucket for Enterprise Frontier Safeguards (EFS). The company knows that customer by the user profile ID `uprof_011CZkZCu8hGbp5mYRQgUmz9`.

**Before the deploy.** The customer first picks `acme.efs.data` as a bucket name, then changes it to `acme-efs-data`, because the CloudFormation template's `BucketName` parameter rejects dots and accepts only lower-case letters, digits and hyphens. It sends the company three items: its AWS account ID, that bucket name and the AWS region. The company registers the bucket, and the name later deployed has to be the name that the company received.

**The digest.** `RoleDigest` is a 20-character lower-case hex value bound to one combination of organization ID, user profile ID and bucket name. The profile ID goes after a colon:

```bash
printf %s 'anthropic-efs:<OrganizationId>:uprof_011CZkZCu8hGbp5mYRQgUmz9/acme-efs-data' |
  sha256sum | cut -c1-20
```

Any other value leaves Anthropic unable to locate the roles.

**The deploy.** The customer runs one stack, with `UserProfileId` at the end of the command:

```bash
aws cloudformation deploy --stack-name anthropic-storage-<RoleDigest value> \
  --region us-east-1 --template-file <file> \
  --capabilities CAPABILITY_NAMED_IAM \
  --parameter-overrides OrganizationId=... BucketName=acme-efs-data RoleDigest=... \
  UserProfileId=uprof_011CZkZCu8hGbp5mYRQgUmz9
```

The region must be the one entered in the Claude Console, or the bucket fails **Test setup**. `UserProfileId` defaults to empty, and this bucket must not be deployed that way. With the value set, the roles accept only the calls that Anthropic makes for this customer. Empty, they would accept calls for the company's entire organization, which can include its other customers.

**After the deploy.** The customer tells the company that the stack is up. The company then presses **Test setup**; the customer does not.